**Troubleshooting: Claude isn't following our organization instructions**

This entry is for Owners and Primary Owners on Claude Team and Enterprise plans who saved organization instructions, the custom instructions Claude follows across the whole organization, and don't see the expected behavior.

**Which product is in use?** Organization instructions apply in chat, Claude Cowork, and Claude Code. Claude for Excel, Claude for PowerPoint, Claude for Word, and Claude for Outlook are outside their scope, so seeing no effect in those four products is expected.

**How long ago was the change saved?** After "Save changes" is clicked, the update may need up to an hour to take effect across Claude products.

**How was it tested?** Open a new conversation after saving and ask several different types of questions. That shows whether the instructions work across a range of topics.

**Does the instruction try to switch off a safeguard?** Organization instructions can't disable Claude's built-in safety guidelines or content policies. Anything that conflicts with Claude's core training won't be followed.

**Does a user's own instruction say the opposite?** Each user can set individual instructions for their own conversations. In a direct contradiction Claude favors the organization level: "Always respond in formal English" from the organization beats "use a casual tone" from a user, and the reply is formal. This prioritization depends on prompt-level instructions, however, so rare edge cases of direct contradiction may turn out differently. Testing is the way to confirm the result.